A custom tool's permission policy in Claude Managed Agents (beta) is not a shield for that tool's credentials. It settles whether the model's call to the tool runs, and its effect goes no further. Other code on the self-hosted worker's host can still reach the tool's credentials or code directly, and the `bash` commands an agent runs count as such code. For a tool that needs `always_ask` or `auto`, serve it from a process the sandbox can't reach.